**Four roles, four files in a C++/CLI wrapper**

Native callback classes get a file of their own when a native C++ library is wrapped for C# in the layout suggested by the Zoom plugin's Video SDK Windows UI guide (Anthropic's knowledge-work-plugins repository). Those classes use `gcroot`, a garbage-collector-safe reference from native code to a managed object, and they go in `NativeCallbacks.h`. The precompiled header is `Stdafx.h`. A header defines the managed ref class and a `.cpp` file implements it, named `MyWrapper.h` and `MyWrapper.cpp` in the template. Together the four make up the `MyWrapper/` folder.